**An unanswered approval request doesn't freeze the session**

Asking for approval and being blocked by it are different things in some agent sessions. An agent can send a request to a human reviewer, keep going, and carry out the risky step, such as paying a refund, while the request sits unanswered. That happens unless another control holds the step back. The behavior comes from async tools in Claude Managed Agents, a beta under the `managed-agents-2026-04-01` header, where tools are called from scripts and the agent stays busy while a call waits on you.